Next to every worker in a comic-book lettering checker sits a small X. Clicking it sends `user.interrupt` with that worker's ID in `session_thread_id`, yet the worker keeps proofreading speech bubbles.

Those workers are threads of a dynamic workflow run, a multi-phase job started by the agent in Claude Managed Agents (beta). What `user.interrupt` does there depends on its target:

- With no `session_thread_id`, or with the primary thread's ID, it stops the agent's current turn.
- With the ID of a thread that belongs to a run, it stops nothing.

The run is not ended in either case. The X buttons on run threads should go, since they have no effect. A single button can interrupt the main agent's turn, and when the studio wants the proofreading itself to end, the app sends a `user.message` asking the agent to stop its runs.